**Our traffic mixes trivial lookups with hard analysis. Do I have to decide per request how much Claude should think?**

On Claude 4.6+ models you can leave that decision to the model. Adaptive thinking is the mode in which Claude decides dynamically when to think and how much, and it is the recommended thinking mode for those models. The recommendation covers:

- Fable 5, 5.1 and 5.2,
- Mythos 5, 5.1 and 5.2,
- Opus 4.6 and later,
- Sonnet 4.6 and later.

In the Anthropic C# SDK, the mode is represented by the `ThinkingConfigAdaptive` class, which you assign to the `Thinking` property of `MessageCreateParams`. Models older than 4.6 work differently: they use a fixed token budget, set with `ThinkingConfigEnabled` and its `BudgetTokens` property.